A first-time open-source contributor has found a bug in the Anthropic SDK for TypeScript and needs to know whether the file he is about to edit was written by a person or produced by a program. The CLAUDE.md of the anthropic-sdk-typescript repository draws that line. The directories `src/lib/`, `src/helpers/`, `src/tools/` and `examples/` are hand-written, and the generator, the program that writes the SDK's generated code, never touches them. Three methods in `src/resources/beta/messages/messages.ts` are hand-written as well: `stream()`, `parse()` and `toolRunner()`.

The platform packages under `packages/` lean the other way. There the generator writes each package's `src/`, most of its tests, its `package.json` and its build files. Those build files are `build`, `tsc-multi.json`, the `tsconfig*.json` files, `vitest.config.mts` and `tests/vitest-globals.d.ts`.